After changing the model name in her clinic-scheduling bot, Amara sees requests that used to work come back rejected. All of them share one trait: they force the model to call one of her functions.

The cause is the `tool_choice` setting, which governs how the model picks among the tools in a request. On Claude Opus 5.5, the `tool_choice` types `any` and `tool` return a 400 error. Anthropic's guidance is to use the type `auto` together with strict tool use instead. Amara's fix is to search her code for every request to Claude Opus 5.5 that sets `tool_choice` to `any` or `tool`, change the type to `auto`, and adopt strict tool use for those requests. Resending an unchanged request will not help, because Claude Opus 5.5 rejects those two types.